**Changing the model training choice while on mobile**

No computer is needed to change whether Anthropic uses a consumer Claude account's data for model training. On a mobile device, someone with a plan such as Free, Pro or Max picks their name in the settings menu, opens Settings, and goes on to Privacy. The button to use appears beneath the label "Help Improve Claude", and it toggles the model improvement setting between off and on.